# Config review: an SSH config for Claude Desktop sessions on macOS or Linux

A teammate proposed this `~/.ssh/config` for SSH sessions in Claude Desktop. Angle brackets mark placeholders, and the container `devbox` publishes no SSH port.

```text
Host build.example.com
  RequestTTY yes
  RemoteCommand <command that enters devbox>

Host devbox-container
  User dev
  ProxyCommand ssh build.example.com docker exec -i devbox /usr/sbin/sshd -i

Host internal
  ProxyCommand <proxy-program> <arguments>
```

**Comment 1, on `build.example.com`.** Connecting Desktop to this entry won't place the session in `devbox`. With `RemoteCommand` entering a container, the session stays on the machine that `ssh` logs in to. The `devbox-container` entry, which uses a `ProxyCommand`, is the right approach.

**Comment 2, on the same two lines.** They also break `devbox-container`, whose `ProxyCommand` runs `ssh` to this machine. While either setting remains, `ssh` reports `Cannot execute command-line and remote command.` or `Bad packet length`. Please delete both, and expect `ssh build.example.com` to open a shell on the machine itself afterward.

**Comment 3, on `devbox-container`.** The entry is correct, but it depends on the container. Confirm that `devbox` has the OpenSSH server, that its host key persists when the image is rebuilt, and that `ssh` logs in as `dev` without a prompt.

**Comment 4, on `internal`.** If Desktop shows `Proxy program not found` or `Install <host>’s proxy program, or fix its path` for this entry, replace the bare program name with its full path. Exporting a `PATH` that includes the program's folder is the other fix.